**Which tunnels get listed when you build an agent in the Console?**

Only tunnels that belong to the session's workspace and hold at least one active certificate are described as appearing for selection, and they sit ahead of the public connector catalog. This applies to MCP tunnels on Claude Platform (research preview) used with Claude Managed Agents. You see the list by starting a session at `platform.claude.com/sessions`, choosing **Create new agent** so that you can edit the Model Context Protocol servers, then clicking **MCP server** under **MCP servers** and expanding its dropdown.